One successful retry is not the end of the beta fix for a thinking-block prefix mismatch in the Claude API, because every later request in that conversation needs the same header and setting as the retry. Users of Claude Sonnet 5.5 or Claude Haiku 5.5 must also send `thinking: {"type": "adaptive"}`, the only mode in which `block_binding` works on those two models. The pair to repeat is the `thinking-binding-controls-2026-08-01` beta header and `thinking.block_binding.prefix_mismatch_behavior` set to `"drop_block"`.